**Q: I want to pull past call metrics and call logs from the Zoom Phone Dashboard, then drill into a single call's details. How many different scopes am I looking at?**

Two. According to the granular OAuth scopes reference in the partner-built Zoom plugin for Claude (anthropics/knowledge-work-plugins), the Dashboard endpoints "List past call metrics" and "List call logs" share `phone:read:list_call_logs:admin` or `phone:read:list_call_logs:master`. The drill-down call, "Get call details from call log", uses a different scope: `phone:read:call_log:admin` or `phone:read:call_log:master`. The names are close, so check them carefully. The listing scope is the plural `list_call_logs`, and the detail scope is the singular `call_log`.